**Interview prep: a strong answer on Claude API tools and cache invalidation**

*Prompt given to the candidate:* "Your agent uses prompt caching on the Claude API, with the browser use tool, the web search tool and the tool search tool. Three events occur. A request includes a screenshot after several with no images. A feature flag disables web search for one request. Claude discovers a deferred tool. Rank the events by cache damage."

*Model answer:* "I would begin with the hierarchy. The cache is a prefix running `tools`, then `system`, then `messages`, and a change invalidates its own level plus whatever follows.

"The feature flag does the most damage. An app that enables web search on some requests and disables it on others invalidates both its system cache and its messages cache at each toggle.

"The screenshot comes second. In a browser use conversation, screenshot presence affects the messages level, and going from no images to images, or the reverse, invalidates the messages cache.

"Tool discovery does no damage. A deferred tool, one set with `defer_loading`, is outside the system-prompt prefix, and tool search brings it in as a `tool_reference` block appended to the conversation history. The cached prefix survives."

*What interviewers listen for:* The candidate should generalize that tools touch different levels. Web search and web fetch toggles hit system and messages, whereas screenshots in computer use or browser use concern messages. A top answer adds that, on models with preserved thinking, adding the web search tool can lead to a 400 error when invalidated thinking blocks are sent back, and that changing tools by appending a message avoids it.